# Teacher FAQ: joining your district's Claude for Teachers organization

These answers are for staff at a US K-12 school or district that has set up a Claude for Teachers organization.

**Why was my Claude account notified about a migration?**
Your admin clicked "Migrate accounts" for the district's email domain. That starts a 30-day window and notifies every Claude account already on the domain, including individual Claude for Teachers accounts.

**What are my options?**
You can bring what you can, start fresh, or do nothing. Not everything can move.

**What happens if I ignore the notice?**
The account closes at the deadline. It is then deleted, along with its data, per Anthropic's data retention practices.

**How do I keep a copy of my data?**
Before the deadline, export and download it from Organization settings > Data and privacy. If you can't export, contact Support, also before the deadline.

**I started at the district after the migration. How do I get in?**
Sign in with single sign-on (SSO), which places you directly in the organization.

**What does the organization include?**
At no cost, staff get the full Enterprise product: Claude on web, desktop, and mobile, plus Claude Code, Cowork, and Claude Design. Your usage allowance matches that of an individual Claude for Teachers account. Admins decide which features, models, and connectors are enabled.

**Is anything built for teaching?**
The K-12 teaching plugin is included, and so is the Learning Commons connector. Learning Commons supplies state standards, the underlying learning components and progressions, and high-quality curricula.